An accountant wants to get outdoors on Saturday with his dog, but he has a sore knee and little patience for redoing a search every time he changes his mind.

Anthropic used a case much like this on April 23, 2026 to show how connectors, the links that give Claude access to an app on the user's behalf, appear dynamically in conversations. In the example, a user asks Claude to recommend a weekend hike, and the AllTrails connector surfaces trails nearby that match the user's preferences. The user can then refine the recommendations by asking for something shorter, more scenic or dog-friendly without leaving the thread. For the accountant, that means asking for a hike first, then following up in the same conversation with a request for a shorter, dog-friendly trail.